Resource usage and rendering constraints are the two themes behind most common questions about Zoom meetings embedded in a web page, according to a reference on the Zoom Meeting SDK for web. That reference is titled "Web: Performance and CPU (Meeting SDK)". It ships with the partner-built Zoom plugin for Claude, which is found in the `partner-built/zoom-plugin` directory of the GitHub repository anthropics/knowledge-work-plugins.